**The `server-side-fallback-*` family has exactly two members**

`server-side-fallback-*` is the naming pattern for the beta values that enable `fallbacks`, the Claude API parameter that passes a refused request to another model. The accepted values are `server-side-fallback-2026-06-01` and `server-side-fallback-2026-07-01`. Anything else beginning with that prefix produces an HTTP 400 response. In the Python SDK the value goes in the `betas` list of `client.beta.messages.create(...)`:

```python
betas=["server-side-fallback-2026-07-01"]
```

The scalar form `fallbacks="default"` narrows the choice further, to the `2026-07-01` value only.